**The Agent Proxy runs inside our own network, so I figure our sessions' secrets never reach Anthropic. Am I missing something?**

You are. The self-hosted Agent Proxy adds saved credentials to sessions' requests from inside your network, but it also sends data to Anthropic. When sessions in a Claude Code self-hosted environment go through it, Anthropic receives the proxy's checks and the GitHub traffic that the proxy relays, in addition to the conversation. That data can include secrets your sessions send, such as cookies, API keys in headers and query-string tokens.

Self-hosted environments are in public beta on Team and Enterprise plans. The Agent Proxy is in public beta too, and it needs Claude Tag.